The outline-builder skill, part of the law-student plugin in Anthropic's claude-for-legal repository, scaffolds course outlines and marks what is missing from them. It writes `[GAP — fill from class notes]` on a topic for which it has no reliable source; it won't invent a rule there, and the student supplies the rule from their notes. It writes `[NEEDS CASES — rule stated but no illustrating case]` where the rule is already in place but no case illustrates it.